**Worked example: finding one member's role and join date**

An administrator wants to know what role Jane Doe holds and when she joined the organization. The Claude API's List Users endpoint, `GET /v1/organizations/users`, answers this. It is one of the beta organization endpoints and lists the organization's members. Because Jane's address is known, the optional `email` query parameter, which takes a value in email format, narrows the list:

```bash
curl "https://api.anthropic.com/v1/organizations/users?email=user@example.com" \
    -H 'anthropic-version: 2026-10-21' \
    -H "Authorization: Bearer $ANTHROPIC_API_KEY"
```

The `anthropic-version` header could be dropped, as it is optional for this endpoint. In the response, the `data` array holds `BetaOrganizationUser` objects like this one:

```json
{
  "id": "user_01WxYzAbCdEfGhJkMnPqRsTu",
  "added_at": "2024-10-30T23:58:27.427722Z",
  "email": "user@example.com",
  "name": "Jane Doe",
  "role": "admin",
  "type": "user"
}
```

The join date comes from `added_at`, an RFC 3339 datetime string marking when the user joined the organization, here 30 October 2024. Jane's organization role is in `role`, and its value is `admin`.

Two fields can be confused because both may contain the word `user`. The `type` field is the object type and reads `"user"` for every member. The `role` field is a `BetaOrganizationRole` and varies: it can be `admin`, `billing`, `claude_code_user`, `developer`, `managed`, `membership_admin`, `owner`, `primary_owner` or `user`. Code that branches on a member's role should read `role`, since `type` never changes. The remaining fields, `id`, `email` and `name`, identify the member.